**Q: Our setup has a script that hands Claude Code its credential. If the API rejects that credential mid-session, will Claude Code fetch a new one?**

Yes, when the script is configured as `apiKeyHelper`. If an `apiKeyHelper` script supplies the credential and the Anthropic API returns a `401` or `403`, Claude Code re-runs the script and retries the request with the script's fresh output. This works whether Claude Code reaches the API directly or through an LLM gateway, and the retries use the full retry budget, which is Claude Code's allowance of automatic attempts.

The exception is a broken script. When the script itself fails on the re-run, Claude Code shows "Your apiKeyHelper script is failing" instead.